Handler code for a Claude Managed Agents webhook (a signed HTTPS POST that Anthropic sends when a resource changes state) has a short job list. It branches on `data.type`, retrieves the resource through the ID field named for that resource, and replies with any 2xx status so that the delivery counts as acknowledged. For a session, the ID field is `data.session_id`; `data.id` is deprecated. This Flask excerpt uses the Anthropic Python SDK, where `client` is `anthropic.Anthropic()` and `notify_user` is the application's own function:

```python
event = client.beta.webhooks.unwrap(
    request.get_data(as_text=True),
    headers=dict(request.headers),
)
data = event.data
match data.type:
    case "session.status_idled":
        session = client.beta.sessions.retrieve(data.session_id)
        notify_user(session)
return "", 204
```